Sam built a migration agent and wonders whether his code must feed the checklist back so that Claude can see what remains. In a Claude Agent SDK session that has the Task tools, two of them already cover reading: Claude can read the todo list back with `TaskList` and fetch one task's full details with `TaskGet`. `TaskCreate` and `TaskUpdate` complete the set of four. In Claude Code v2.1.268 and later, they are defaults only on Claude Opus 4.7, Claude Sonnet 4.6, Claude Haiku 4.5 and earlier models, and `CLAUDE_CODE_ENABLE_TASKS=0` swaps them for `TodoWrite`. Newer models track multi-step work without a written list, so Sam should opt in only if his application reads the tool calls. One way in Python:

```python
options = ClaudeAgentOptions(env={"CLAUDE_CODE_ENABLE_TODO_TOOLS": "1"})
```

Naming one of the tools in `allowed_tools` (`allowedTools` in TypeScript) also opts the session in.